While tidying the infrastructure repository for a hotel concierge app, a developer finds the Terraform file that created the team's Claude safety-data bucket on Google Cloud. The team is moving off that bucket, so deleting the file looks like harmless cleanup, especially since he counts on `prevent_destroy` for protection.

The file is the setup file for customer-owned storage in Enterprise Frontier Safeguards (EFS), the Claude Platform beta that keeps Sealed Safety Data in the customer's own bucket. It has to stay together with its Terraform state. Once the file is gone, Terraform plans to destroy everything still in the state, and `prevent_destroy` no longer stops it.

What he can do is keep the file and stop pipelines from applying it. After the Anthropic account team confirms that Anthropic has stopped using the bucket, a targeted `terraform destroy` removes only Anthropic's grants.